`/claude-api cost-optimize` is the workflow for cutting Claude API spend per completed task. It finishes by handing over two deliverables. The first is the cost profile and plan, which records the starting assumptions, the token profile, and which cost levers (individual ways to reduce spend, such as prompt caching or lower effort) were chosen or skipped. The second is the changes themselves, delivered as one diff per lever, either applied and measured or left as proposals.